`GET /v1/compliance/organizations/{organization_id}/security_posture` is a Compliance API endpoint that was added on November 5, 2026. It returned the current Security posture results of the organization identified by `organization_id` in the path.

```
GET /v1/compliance/organizations/{organization_id}/security_posture
```

The endpoint was part of the Security posture data that the Compliance API began to include that day, which was in beta and meant for Claude Enterprise organizations.